A committed `.mcp.json` is how Claude Code cloud sessions outside a project's threads get their Model Context Protocol (MCP) servers. Commit the file, which defines the servers as JSON entries, to your repository, and a session with one repository loads it. Cloud threads inside a project are the exception: they use your claude.ai connectors instead of the file.